Two colleagues at a film-festival submissions platform read opposite results from one prompt change. After their Claude Haiku 4.5 agent was told to check with a stronger model more insistently, code fixes improved while answers researched from festival websites seemed to slip.

Both observations match Anthropic's measurements for the advisor tool, the beta Messages API feature (type `advisor_20260301`) through which an executor model consults a stronger advisor. The alternative Haiku coding block, a system prompt for Claude Haiku 4.5 executors, buys coding quality at the expense of lookup accuracy. Close variants of it, compared with the built-in default on internal benchmarks, gave:

| Benchmark | Change |
| --- | --- |
| Coding pass rate | roughly +7.5 percentage points |
| Browse-comprehension accuracy (n = 1,266) | roughly −4 percentage points |

The block suits predominantly coding or write work. With substantial browsing in the mix, the team should keep the standard suggested blocks or apply the Haiku block only to coding traffic.